`run_presentation`, in `commerce_common/presentation.py` of anthropics/commerce-agents, is the one runner for presentation tools, the tools that display UI components. It takes a call that the executor has already validated, enriches it with server-side data, and emits the `ui` event. The two audiences receive different things: the model reads the executor's `displayed_text` together with any notes from the enrich hook, and the enriched payload is sent to the host only.